**Changing tools without losing the prompt cache**

An agent may need a new tool on a later turn, or may be finished with one it used earlier. With the `mid-conversation-tool-changes-2026-07-01` beta header, the Claude API accepts such additions and removals between turns and keeps the prompt cache intact. At its beta launch, support covered Claude Opus 5, Claude Opus 4.8, Claude Mythos 5, and Claude Fable 5. The feature is named mid-conversation tool changes.